Claude for Nonprofits is where eligible nonprofit organizations can learn about discounted pricing for Claude. The discount covers the Team and Enterprise plans, which are the plans for organizations using Claude with a team. It depends on eligibility, and it is separate from the individual plans (Pro, Max and Ultra), which have no standard discounted pricing.